**The packing list was saved but never returned**

A moving company's quoting tool gets a reply saying Claude saved `/tmp/packing_list.xlsx`, yet the response holds no file ID. Claude's code execution tool returns only files at the top level of `$OUTPUT_DIR`, the per-command output directory. Anything written elsewhere is left out of the result but remains in the sandbox container.

To fetch it, reuse that container and ask for a copy. With the Python SDK, where `first` is the earlier response:

```python
second = client.messages.create(
    model="claude-opus-5-6",
    max_tokens=4096,
    container=first.container.id,
    messages=[{"role": "user", "content":
        "Copy /tmp/packing_list.xlsx into $OUTPUT_DIR and list that directory."}],
    tools=[{"type": "code_execution_20250825", "name": "code_execution"}],
)
```

The new Bash result's `content` list then carries a `file_id` for the Files API. An expired container cannot be reused; referencing one returns an error.